build-a-workflow, one of the skills in the Paperform plugin for Claude, builds a Stepper workflow. Such a workflow acts on a trigger, and four kinds of trigger are named: a new form submission, a schedule, a webhook or an app event. The skill tests the workflow's steps and publishes the workflow after confirmation.